The `tool_choice` parameter touches only one level of Claude's prompt cache. Changing it invalidates the messages cache, while the tools cache and the system cache remain valid. Images behave the same way in prompt caching: adding or removing an image anywhere in the prompt affects message blocks and leaves cached tool definitions and system content usable.